**Q: I assume I have to write my own system prompt explaining to the agent when to look at its memory. Is there a recommended template for the Claude API memory tool?**

You don't need one for the basics. The Claude API's `memory_20250818` tool auto-injects a system prompt that does two things. It sets a check-memory-first protocol, and it sets an assume-interruption mindset, in which the agent works as if it could lose its context. The injected text includes:

```
ALWAYS VIEW YOUR MEMORY DIRECTORY BEFORE DOING ANYTHING ELSE... Your context window might be reset at any moment
```

That prompt covers the basic mechanics of using the `/memories` directory. Your own instructions are for shaping what gets saved, for example: "Only write down information relevant to <topic> in your memory system."